**Cancelling pending wakeups and counting them (TypeScript Agent SDK)**

An agent on the Claude TypeScript Agent SDK can cancel its pending wakeups, and the result says how many were cancelled. On Claude Code v2.1.206 or later that count is `cancelledWakeups`, and a 0 there shows no wakeup was pending. From v2.1.202, the result also marks the cancellation with `stopped` set to true. This kind of call leaves a recurring `/loop` cron job in place. The call that does this is the `ScheduleWakeup` tool with `stop: true`.

```typescript
function logStop(output: { stopped?: boolean; cancelledWakeups?: number }) {
  if (output.stopped && output.cancelledWakeups === 0) console.log("Nothing was pending");
}
```